A freelance video editor wants a clear picture of the money coming in and going out, and she has a pile of purchases that need sorting. She banks through Mercury and asks whether Claude can reach that information.

With the Mercury plugin from the Claude marketplace, her account connects to Claude for analyzing finances and for organizing and categorizing transactions. Four of its tools relate to accounts: `getAccounts`, `getAccount`, `getAccountStatements` and `getCashflowSummary`. Three relate to transactions: `listTransactions`, `getTransactionById` and `updateTransaction`.

For her overview, the relevant names are the account tools, including the cash flow summary and the statements. For the sorting job, they are the transaction tools. Mercury's listing asks that outputs be reviewed before any action is taken, since AI-generated responses may vary and are not guaranteed.